**The deliberate overlap in 160.79.104.x**

Anthropic's outbound range `160.79.104.0/21`, from which it connects to customer systems, includes its inbound range `160.79.104.0/23`, which customers connect to for the Claude API, Claude Console and claude.ai. Anthropic designed it this way; it isn't a typo. The shared addresses don't merge the two directions, though. A firewall rule written for traffic going one way has no effect on traffic going the other way.